**Questions and answers: artifacts in a Claude data export**

*Does the export contain my artifacts themselves?*
It contains a list of them, with one link per artifact. Entries can include title, description, type, dates, view counts, and how many people the artifact is shared with. Text, files, comments, earlier versions, and files uploaded to an artifact are excluded. This format is rolling out, and until it reaches you, your export may still carry artifacts' contents.

*Why is an artifact missing from the list?*
Either it was deleted or it is a legacy artifact, one made in a chat before September 16, 2026. The list skips both. A legacy artifact's text can usually be found in its chat.

*What do I need to open a link?*
Sign in with an active Claude account that has access to that artifact. If the artifact is no longer available, the link won't open.

*How do I keep my own copy?*
Open the artifact, then export or download it, provided that option is available for it.

*When should I make those copies?*
Before you delete or close your account. The links can't be opened afterward, and the export emailed to you when a personal account closes has no artifacts in it.

*My export arrived as several ZIP files. How should I extract them?*
A large export may spread the artifact list over multiple ZIPs. Extract each into a separate folder, because the parts may overwrite one another.